A developer who seeds a new Claude Managed Agents (beta) session with a message through `initial_events` won't find that message in the response to the create call. Seeing it means listing the events of the session and checking each one's type. The Python SDK method is `client.beta.sessions.events.list`, called with the ID of the newly created `session`:

```python
for event in client.beta.sessions.events.list(session.id):
    if event.type == "user.message":
        for block in event.content:
            if block.type == "text":
                print(block.text)
```